**Offline access and the two kinds of back end**

**Offline access** controls whether a Linked billing app (Claude Platform, beta) can ask for refresh tokens, and the right value follows from how the back end bills. A back end that bills solely with the operator service account's own credential leaves it off. A back end that bills with customers' own access tokens turns it on. The second group includes apps whose developers simply want each billed request to carry the customer's token.